For a class project, a student called Diego built his first Claude Code plugin. It should react each time Claude uses a certain tool. No error appears, and nothing happens either.

Diego's reaction is a hook, a command tied to an event. Once `/plugin` shows no note beginning `Its hooks.json hooks do not run` in the plugin's details, two parts of the definition need checking.

The first is the event name. Event names are case-sensitive and have to match exactly, so `PostToolUse` must carry that capitalization, and Diego's lowercase spelling doesn't match.

The second is the `matcher`. For a tool event such as `PostToolUse`, the hook's `matcher` has to match the name of the tool. If both are right, he triggers the event with debug logging on and reads the log.